**Q: We just finished a migration, but nobody touched our On-Call Kit playbooks, so the old replay grades still stand, right?**

No. The `eval/replay.md` file in Anthropic's On-Call Kit names this as the moment teams forget. The replay evaluation, which grades playbooks against resolved incidents, should be run again after major infrastructure changes such as a migration, a replaced tool or a new architecture. The file's reasoning is that "playbooks rot when the system changes underneath them even if no one edited a word." For this run, it says to use incidents from after the change. After your migration, that means picking test incidents that happened once the migration was in place.